**I maintain our internal model comparison table. Can I just duplicate the Claude Fable 5.1 row for Claude Mythos 5.1?**

Most of it. Claude Mythos 5.1 (`claude-mythos-5-1`) is the same model as Claude Fable 5.1, so capabilities, limits, per-token pricing and API behavior copy across, with one behavioral exception. The history-editing check, which applies when a request changes earlier turns of a conversation, is enforced by default for Claude Mythos 5.1 on the Claude API, Vertex and Foundry.

Edit the access column too: Claude Mythos 5.1 is offered only to verified organizations. It is also the previous Mythos, so note the recommendation for new work, which is `claude-mythos-5-2` where the organization has access and `claude-fable-5-2` where it does not.